A "3P update," in the internal-comms skill of Anthropic's anthropics/skills repository, is a team update organized around three subjects whose names begin with P: Progress, Plans and Problems. The skill is a set of resources for writing internal communications in a company's preferred formats, and it lists 3P updates first among the kinds of writing that it is used for. Its guideline file for this format is `examples/3p-updates.md`, which the skill labels as being for "Progress/Plans/Problems team updates."